Every Monday, Adaeze emails department heads at her insurance firm to ask who has been using Claude, then guesses at an overall trend for her rollout update. A colleague who writes Python offers to replace the emails with two calls.

Both come from the beta analytics resources of the Anthropic Python SDK, with `client` as the SDK client and `params` as the request parameters:

```python
days = client.beta.organization.analytics.summaries.list(**params)
people = client.beta.organization.analytics.users.list(**params)
```

The first sends GET /v1/organizations/analytics/summaries and returns `SyncPageCursor[BetaAnalyticsSingleDayActivitySummary]`, which suits the day-by-day trend. The second sends GET /v1/organizations/analytics/users and returns `SyncPageCursor[BetaAnalyticsUserActivity]`, which suits the question of who is active. `SyncPageCursor` is the page object that wraps the items in both cases; the bracketed name is the item type.